**Q: How can my app tell whether an end user can do something to lift a restriction on their Claude API user profile?**

Read the `action` field on the `restriction` entry in the profile's `enforcement_actions` array. A restriction is a limit Anthropic has placed on how it serves the end user. When `action` is `verify`, the user can clear it now by passing an identity check. When `action` is `null`, the user can do nothing at present to clear it. That `null` case includes the period while Anthropic reviews an identity check the user already submitted, so prompt for verification only on `verify`. Responses under `user-profiles-2026-09-04` and earlier beta headers omit `enforcement_actions` entirely.